The customer's policy is what an authorization server applies to the calling agent when it verifies a Claude Managed Agents workload authorization grant (a short-lived agent JWT, in beta by request). Checking the issuer alone lets every agent in the customer's organization get access. Customers should be able to choose between one policy for all of their agents and narrower access by `workspace` or `agent_id`.